**`allowedPluginMarketplaces`: installing without a commit SHA in Claude Desktop**

`allowedPluginMarketplaces`, the Claude Desktop managed configuration key for plugin marketplace entries, changed twice in December 2026. In v18.57950.1 (2026-12-08), a marketplace in a private repository that has a credential and installs automatically no longer needed a commit SHA, and it followed the newest version. In v19.9903.0 (2026-12-10), automatic entries on your own server, and those for four of Anthropic's marketplaces, also began to install without a commit SHA and follow the newest version. Setting `installationPreference` to `available` keeps such an entry from installing.